**Egress from our cluster only goes through a corporate proxy. Is that a dealbreaker for MCP tunnels in Claude Enterprise?**

No. The tunnel stack, the containers that you run in your network so that members can use a private Model Context Protocol (MCP) server from claude.ai, can reach Anthropic through an HTTP forward proxy. What the stack can't do without is outbound connectivity. The tunnel client (`tunnel-client`) opens outbound connections to Anthropic with a connect token and stays connected, and Claude's encrypted requests then travel over that connection to `mcp-proxy` and on to your MCP server. Keep the two proxies apart when you plan: your forward proxy carries the stack's outbound traffic to Anthropic, while `mcp-proxy` is the stack component that matches each request's hostname to a route.